# Troubleshooting: Claude Code's binary download drops or times out

**Symptom.** `claude install` or `claude update` ends with this text:

```text
The connection dropped while downloading the update (attempt 3/3: aborted). Check your network — proxies sometimes cut off large downloads.
```

When the command was `claude update`, the words `Failed to install native update` come before the message.

**Meaning.** The connection to the download server closed partway through fetching the Claude Code binary, and the retries didn't recover it. Inside the parentheses are the attempt that failed and the network error underneath it.

**Related symptom.** A transfer can also stay connected and still move too slowly. If it hasn't finished within 10 minutes, it fails with `Download timed out: exceeded the total deadline`. The remedies below cover both messages.

**Remedies.**

1. Run `claude update` again. If you got the timed-out message, do it from a faster or less throttled network.
2. On a network that requires a proxy, set the `HTTPS_PROXY` environment variable first, then run the installer or `claude update`.
3. When a corporate proxy closes the transfer each time, ask your network team to allow the full download from `downloads.claude.ai`.

**Version note.** Before Claude Code v2.1.202 this download was not retried. One dropped connection failed it immediately, and the only error shown was the bare word `aborted`.